Grace's accounting assistant picks an image decoder based on the label that a connected server gives each thumbnail. One day a file labeled as PNG turns out to hold something else entirely, and her app passes it along to be drawn anyway.

The Model Context Protocol (MCP) specification, version 2026-07-28, covers this in its security rules for `icons`, the visual identifiers that servers expose. Consumers must validate MIME types and file contents before rendering and treat the MIME type information as advisory. The content type is to be detected via magic bytes, the identifying bytes in the file itself. An icon is rejected on a mismatch or an unknown type, and consumers maintain a strict allowlist of image types.

Grace should therefore inspect the downloaded bytes, compare the detected type with the declared one, such as `"mimeType": "image/png"`, and render only matching types on her allowlist.